Pocket Capture deals with field lead capture, which is the collection of leads through QR codes, links and forms used at events, booths and sites. Its connector for Claude, listed in the Claude marketplace as Mojo — Pocket Capture, makes that capture operation something a user can simply ask about. After connecting it, the user puts questions about their own operation in plain language.